The `platforms` clients in Anthropic's Rust SDK (the `anthropic` crate) are its clients for cloud platforms, and support for Claude Managed Agents (beta) is not uniform among them. Exactly two have the Managed Agents methods: `platforms::aws` and `platforms::google_cloud`. The methods in question are the ones under `client.beta()`, such as `client.beta().agents()` and `client.beta().environments()`. Any other cloud platform client in the crate lacks them.